A Unity client can fail to join a Zoom Video SDK session even though native clients join successfully. The step to take is to validate the wrapper, confirming that for this version it supports the same join and token expectation. The Zoom plugin's Video SDK Token Contract Test Spec, kept in Anthropic's knowledge-work-plugins GitHub repository, lists this diagnostic under the symptom `works native, fails Unity`.